Clearance and FTO and OSS review are two sections of the ip-legal plugin's practice profile in Anthropic's claude-for-legal repository. FTO stands for freedom to operate and OSS refers to open source software. In the map shown by `/ip-legal:customize`, Clearance and FTO covers search vendors, clearance confidence thresholds and the FTO opinion format. OSS review covers license tier policies, ship-blocker licenses and the review cadence for new dependencies.